**Q: Estimating effort: two client classes for Claude spend reporting, one for Console orgs and one for Enterprise orgs?**

Budget for one. The Usage and Cost Analytics API (beta) serves Claude Console and Claude Enterprise organizations with the same endpoints, parameters and response fields.

Make the credential configurable, because it varies by organization type. A Console organization sends a Console Admin API key or another Admin API credential, such as an `org:admin` access token. An Enterprise organization sends a key with the `read:analytics` scope.

One use belongs to the Enterprise side: chargeback by project, where cost and token usage are broken down by claude.ai project and project tag.